A finance director has heard that a proposed marketing consultant looks fine as a contractor for tax purposes, and she asks the company's attorney whether that settles the matter. It may not, because different legal purposes can be governed by different tests.

The attorney runs the worker-classification skill from the employment-legal plugin in Anthropic's claude-for-legal repository. The skill anticipates split results and gives the example of a worker who is defensible as an independent contractor for federal tax but fails a state wage/hour test. When tests give different answers for different purposes, the skill instructs Claude to say so explicitly and to name the controlling purpose and jurisdiction.

The analysis therefore reports the disagreement openly and identifies which purpose, in which state or country, drives the classification call for the consultant's proposed engagement.